**Q: Our GitHub org allows only listed actions. Anything extra to allow for the Claude Security plugin?**

Yes, three actions. When a GitHub organization restricts workflows to a list of permitted actions, using the Claude Security plugin's GitHub Action requires that the organization also allow these:

- `anthropics/claude-code-action`
- `oven-sh/setup-bun`
- `actions/upload-artifact`

The plugin's CI documentation lists this as its second prerequisite, after setting up authentication. The step is conditional: it applies when the organization allows only listed actions to run.